The Taskrabbit MCP connector for Claude, listed on the Claude marketplace as Taskrabbit Booking Assistance, names three capabilities among those it currently supports: availability checks, location-based pricing and scoping conversations. A scoping conversation is a series of questions that Claude asks to understand the user's needs. The listing says these capabilities apply across Taskrabbit's range of home services.